Every morning a support engineer hunts for the same handful of pressing tickets and would rather not rebuild the lookup each time. The search scenario (scenario 5) in the Canopy `BUILD_PLAN.md`, which specifies a JIRA-like app in the archived anthropics/riv2025-long-horizon-coding-agent-demo repository, tests three ways to find issues.

Cmd+K must open a global search that matches a partial issue summary, and selecting a result opens the issue detail. In the Backlog, a quick filter for "frontend" must show only the labeled issues. The advanced filter must accept a query such as:

```
priority = High AND labels = "urgent"
```

That query is then saved under a name, "High Priority Urgent" in the test, and reopened from the sidebar or a dropdown, which is the part that would spare her the daily retyping.